**I'm an engineer, and I'd like to save what comes back from the CoCounsel Legal connector into an embeddings store for our own retrieval setup. We wouldn't train anything on it. Is that allowed?**

No. The Usage Terms on the Claude marketplace page for the Thomson Reuters CoCounsel Legal connector cover retrieval as well as training. You must not use Thomson Reuters content to train, fine-tune, or improve any AI or machine-learning model. You also must not use it as a knowledge base, index, embeddings store, or retrieval or inference source for any AI system, and retrieval-augmented generation is named specifically. Your embeddings store falls under that second part even with no training involved. The prohibition holds whether you act directly or through any tool, agent, model, or interface, including a model context protocol (MCP) connection.